**The `mcp-tunnels-2026-06-22` beta value**

`mcp-tunnels-2026-06-22` is the value of the `anthropic-beta` header that the Claude Tunnels API requires. Requests to that API must carry it, including calls to Archive Tunnel, the endpoint that irreversibly archives an MCP tunnel. The header line reads:

```
anthropic-beta: mcp-tunnels-2026-06-22
```

The Tunnels API is in research preview and may change without a deprecation period.